After moving to Amazon Bedrock's `bedrock-runtime` endpoint, a board game rules assistant began failing with a 400 on every request. On the first-party Claude API the same code had worked: one setting at the top level of the request let the app reuse its long rulebook from question to question.

That setting is top-level `cache_control`, which turns on automatic prompt caching. Automatic caching is generally available on the Claude API, Claude Platform on AWS, Bedrock, Google Cloud Vertex AI and Microsoft Foundry, and so is prompt caching with 5-minute and 1-hour durations. The `bedrock-runtime` endpoint is the exception: top-level `cache_control` returns a 400 there.

The fix is to remove the top-level field and use explicit cache breakpoints on that endpoint. This matters for Claude Fable 5.2 and Claude Mythos 5.2, which Bedrock serves on `bedrock-runtime` only.